# Questions payers ask about loading claims into the fraud-detection skill

These answers come from `LOAD-CLAIMS.md`, the onboarding guide of the fraud-detection skill in the GitHub repository anthropics/healthcare.

**We only receive X12 837 claim files from a clearinghouse. What should we send?**
One recent 837P or 837I file. Claude reads the start with `head -c 50k file.x12` to see the ISA/GS/ST envelope and the 2300 (claim), 2400 (line) and HI (diagnosis) loops. Its `ingest.js` converter later sends 2300 to the `claims` table, 2400 SV1/SV2 to `claim_lines` and HI to `claim_dx`.

**Our claims are FHIR resources. What is needed?**
The server's base URL with a bearer token, or an export in ndjson (newline-delimited JSON). In `ingest.js`, `Claim.item[]` supplies lines, `Claim.diagnosis[]` supplies diagnoses and `Claim.provider` supplies `billing_npi`.

**Claims are behind an internal API. Does that work?**
Yes. Given the endpoint, authentication and one example request, Claude writes `ingest/<payer>/fetch.js`, which paginates into ndjson. The result is then treated as a flat file.

**Nobody here knows where claims are kept, or access isn't allowed.**
Claude asks which tool analysts open to view a claim, and if that fails, who in data or IT owns the claims warehouse. Where direct access is refused, a one-time CSV or Parquet extract of roughly 6 months of professional and institutional claims with member IDs suffices to build the mapping. Production access can come afterward.

**Do we need a column marking Medicaid claims?**
Not for NCCI routing. The `lob` argument, rather than a per-claim column, sends detectors D1, D2 and D11 to the Medicaid MUE/PTP edit tables. State plan amendments, fee schedules and other state-specific Medicaid coverage policy arrive as a per-customer feed and are not pulled from public data.